For a video tile to follow the current speaker in a Zoom Meeting SDK Custom UI app on Windows, showing the tile is only part of the work. The partner-built Zoom plugin's example (anthropics/knowledge-work-plugins) warns that an element created with `VideoRenderElement_ACTIVE` does not begin tracking from `Show()` by itself. A second call on the `IActiveVideoRenderElement` pointer is required, and that call is `Start()`:

```cpp
pActive->Show();
pActive->Start();
```